An in-house attorney notices a capitalized line at the top of each memo and asks whether it belongs on a public FAQ too. The line is the work-product header set by the practice profile of the product-legal plugin in Anthropic's claude-for-legal repository. It is prepended to launch review memos, feature risk assessments, marketing-claims analyses and triage replies, and depends on the user's role.

Lawyers and legal professionals get `PRIVILEGED & CONFIDENTIAL — ATTORNEY WORK PRODUCT — PREPARED AT THE DIRECTION OF COUNSEL`.

Non-lawyers get `RESEARCH NOTES — NOT LEGAL ADVICE — REVIEW WITH A LICENSED ATTORNEY BEFORE ACTING`.

It does not belong on the FAQ. The header is toggled off for externally facing deliverables such as public FAQs, customer-facing letters and marketing-side communications, following the specific skill's instructions. Before distributing anything, he should confirm the correct marking for his jurisdiction and matter.